# Troubleshooting: web tools fail after the configuration was accepted

These entries cover `web_search` and `web_fetch` in Claude Managed Agents, which is in beta under the `managed-agents-2026-04-01` header. In both cases the API accepted the settings, and the failure appears once the session is running.

## The session emits `session.error` and goes idle

**Cause.** Web tool settings are validated when you create or update an agent, and the session checks them again when it first initializes the tool. A setting that passed earlier may have stopped being valid by then. The session emits a `session.error` event and returns to `idle`. It does not retry, so waiting will not resume the work.

**Fix.**

1. Update the session's tools to correct the setting.
2. Update the agent too, so that sessions created later begin with the corrected configuration.
3. Send a new `user.message` to continue the session.

## Every call from one agent returns `no domain is permitted`

**Symptom.** In a multiagent session, an agent still has the web tool, yet each call returns a `url_not_allowed` error whose text includes `no domain is permitted`. The tool description gives the model the same information.

**Cause.** `allowed_domains` names the only hosts a tool can reach, and a multiagent session enforces every such list that applies to the thread. Here the combined lists share no domain. For example, the session's agent allows only `example.com` for `web_fetch`, while an agent listed in the `predefined_agents` list of `subagents` allows only `example.org`.

**Prevention.** Keep the `allowed_domains` of each listed agent inside the `allowed_domains` of the session's agent. With `example.com` on the session's agent, `docs.example.com` is a workable entry for a listed agent, because a domain covers its subdomains.